Embedding all of a document's chunks at once is the second step of the RAG (retrieval-augmented generation) implementation in "Building with the Claude API", a Claude Academy course. An embedding is text converted to numbers, and `chunks` is the list of sections split from the document. A single Python call covers the full batch because the course's helper handles lists of strings as well as single strings. That helper is named `generate_embedding`.

```python
embeddings = generate_embedding(chunks)
```